Putting a stored document in front of Claude takes only its file ID once the upload is done. With the Anthropic Java SDK (2.56.0 or later, where the Claude Files API is out of beta), the result of `client.files().upload(...)` is a `FileMetadata`, called `meta` below. Its `id()` value goes into a document block for the message, built by passing it to `fileSource(...)` on `DocumentBlockParam.builder()`. The file must not have expired, because a message pointing at an expired file fails.

```java
import com.anthropic.models.messages.DocumentBlockParam;

DocumentBlockParam doc = DocumentBlockParam.builder()
    .fileSource(meta.id())
    .build();
```